**Q: I spotted `auto_raise` on a spend limit in a Claude API increase request response. What does it hold, and does it tell me what the limit goes back to?**

It does. `auto_raise` is a read-only object with `expires_at`, `spend_limit_increase_request_id` and `reverts_to`, which can take an amount form:

```json
"auto_raise": {
  "expires_at": "2019-12-27T18:11:19.117Z",
  "reverts_to": {
    "amount": "50000",
    "type": "amount"
  },
  "spend_limit_increase_request_id": "spend_limit_increase_request_id"
}
```

Only a Claude Enterprise member's per-user limit can have a raise, set when the member's increase request is approved automatically; otherwise the field is `null`. Anthropic reverts the limit some time after `expires_at`. Setting a different amount before the revert, through the API or in claude.ai, ends the raise for good, and the limit is not reverted. Setting the same amount leaves the raise in place.